A platform administrator builds a shared bar for her team that shows how much of each person's spending cap is used, and one colleague's bar overflows its brackets. The team uses Claude Code behind a Claude apps gateway with spend limits, and the status line script reads `rate_limits.spend_limit` from the JSON on stdin (Claude Code v2.1.251 or later). In that object, `used_percentage` runs from 0 to 100 and goes above 100 once a person exceeds the limit, so the script must allow for larger values:

```bash
input=$(cat)
PCT=$(echo "$input" | jq -r '.rate_limits.spend_limit.used_percentage // 0' | cut -d. -f1)
[ "$PCT" -gt 100 ] && PCT=100
echo "spend: ${PCT}%"
```

`resets_at` gives the Unix epoch seconds when the limit's period resets. Both fields come with every response, so they are present whenever `spend_limit` is.